Code that assumes every Claude Compliance API activity names its performer with the same fields will misread some records. An `api_actor` has `api_key_id`, a `system_actor` has `service`, and a `scim_directory_sync_actor` has `directory_id`. The remaining documented variants are `user_actor`, `admin_api_key_actor`, `unauthenticated_user_actor` and `anthropic_actor`, each with its own key fields. The handler has to branch on the nested `type` value before reading anything else, because the Activity object's `actor` field is a discriminated union.